**Making a legacy behavior checkable and ranking its importance**

So that a person can verify a single behavior of a legacy system, the Code Modernization plugin states it in Given / When / Then form and cites the originating file and line. The result is called a business rule card. Some rules matter more than others: getting them wrong would be irreversible, would be costly, or would defeat the purpose of the system. Those receive the label P0, leaving P1 and P2 for everything else.